**A replica that stays ready with a dead database connection**

One way of keeping Claude apps gateway replicas in rotation during a Postgres outage has no time limit, so it also hides a replica that never regains its database connection. A readiness grace period (`store.readiness_grace_seconds`) holds `/readyz` at ready only for up to the configured time. The unbounded alternative is aiming the readiness probe at an endpoint that has no not-ready state at all, which is the liveness endpoint `/healthz`.